**From one comparison request to per-company queries**

Revenue growth "in dollars and percentage in 2021 compared to 2020" is wording the user never typed. The request in the Claude Cookbook's LlamaIndex notebook (March 2, 2024) was "Compare and contrast the revenue growth of Uber and Lyft in 2021, then give an analysis". The quoted phrase came from the Python agent, set up with Claude Opus 5.5 (`claude-opus-5-5`), which put it into one question about Lyft and another about Uber. Those went to `lyft_10k` and `uber_10k`, the query engine tools over each 10-K filing. The component doing this decomposition was the `ReActAgent`.